A university runs many apps in one Azure tenant, and only the course-catalog assistant should be able to call Claude. Its developer needs to name that one workload in the access settings.

Workload Identity Federation handles this through the federation rule, which matches claims in the Microsoft Entra token before an Anthropic access token is issued. Setting `claims.oid` to the managed identity's full object ID, as an exact value, restricts the rule to that identity. For a v2.0 token, where `<APP_ID>` is the audience app registration's client ID, the block looks like this, with the complete object ID replacing the shortened one:

```json
"match": {
  "audience": "<APP_ID>",
  "claims": {
    "oid": "9f8e7d6c-1a2b-3c4d-5e6f-...",
    "tid": "<TENANT_ID>"
  }
}
```

A `subject_prefix` set to the same full object ID is equivalent, and the Claude Console wizard sets both.